In a true crime research app, a refused question shows a "Try another model" button, and users often tap it after a coffee break. The developer also added the beta header only to the retry call. Each retry still pays full price to cache the case files.

Two rules of fallback credit, the Claude Platform beta that discounts caching on a retry after a refusal, explain the bill. First, a refusal comes with a credit token only when the refused request itself carried `fallback-credit-2026-07-01`, so the header belongs on every request that might be refused. Second, the token lasts 5 minutes. Once it expires, the retry pays the cache write price. The fix is to move the header to the original calls and to send the retry inside that window, without waiting on a user who may come back late.